Qlane's connector for Claude lets a user read what a test run found. According to its marketplace listing, each failed case comes with three things: what went wrong, the steps to repeat it, and its evidence. The runs themselves are Qlane's tests of the app in a real browser.